Before adding anything new to Claude, an office manager who plays online chess in the evenings likes to know what she is actually installing and which outside address it talks to. For the Chess Analysis plugin in the Claude marketplace, the listing answers under "What's included" with two components. The first is Pagespool for Stockfish, which connects to `api.pagespool.com`. The second is `chess-analysis`, described as the part to use when someone wants a finished chess game reviewed or analyzed. The plugin as a whole takes a pasted finished game, has the Stockfish chess engine check every move, and produces a page to print. The one address that the list of components names is `api.pagespool.com`.